Pulling a value from a different worksheet in Excel uses the form `='Sheet1'!B7`, while `=VLOOKUP(A7, Table1, 2)` retrieves one from a data table, and advanced lookups pair INDEX with MATCH. For display, `=TEXT(B7, "0.0%")` renders a number as a percentage and `=TEXT(C7, "#,##0")` inserts a thousands separator. These lookup and formatting patterns are listed in the formula reference of the comps-analysis skill, part of the market-researcher plugin in Anthropic's financial-services GitHub repository.